**Why `anthropic-skills` can decline**

The `anthropic-skills` row from `GET /v1/organizations/analytics/plugins` (Claude API, beta organization analytics) collects use of skills that the Claude desktop app adds to some Cowork and Claude Code sessions. Skills used in chat or in cloud sessions almost never add to it. As a result, the row can drop while actual skill use holds steady. One example is work moving to chat or cloud sessions after Chat and Cowork unified, meaning Cowork's features inside claude.ai chat, is turned on.